When a team replies to a due diligence questionnaire, answers a security questionnaire or builds a proposal section, it can draft in Claude from material it has already written and approved. Claude draws on the team's reviewed answers to produce an "accuracy-first response," in the words of the Claude marketplace listing that describes this workflow. The listing is for the AutoRFP.ai connector, which works only with an AutoRFP.ai account.